A `claude-lock.json` file in a repository goes together with Claude Managed Agents beta resources that are defined as files: agents, environments and skills tracked in version control. The command that syncs those definitions is `ant apply`. It will refuse to run after an agent it manages has been updated by some other route, so make changes in the files. The same `ant` CLI also handles API calls from the shell, where `@file` inlining and `--transform` are available.